**Refusing the mods that users install in Claude Code**

To keep users' own mods, meaning plugins that execute code inside Claude Code, from loading, an administrator configures the built-in guard through managed settings. The guard's entry sits in `pluginConfigs` under the key `cc-plugin-sec-default@builtin`, and the option to turn on is `allowManagedModsOnly`:

```json
{"pluginConfigs": {"cc-plugin-sec-default@builtin": {"options": {"allowManagedModsOnly": true}}}}
```

A user can't undo this by writing a different value into a project file, a local file, their user settings, or a file passed with `--settings`, because Claude Code disregards the option in all four places.